Having just created a container for agent memories with Terraform, a backend developer named Lena wants to connect it to a session. Two containers in her workspace share the same label, so she needs a value that points to only one.

The `anthropic_beta_memory_store` resource in the Anthropic Terraform provider exposes a read-only `id`, a String that is the memory store's unique ID. It has the form `memstore_...`, and it is the value used to attach the store to a session. Names can't serve that purpose as a unique reference, because they don't have to be unique in a workspace.

Lena doesn't set `id` in her configuration. She reads it from the resource and uses it when she attaches the store via the session's `resources[]`, which mounts the store as a directory the agent can read and write.